`bundles.targets.list` in the Python SDK returns the targets of one Claude Tag Bundle, a named set of access such as connectors and repositories:

```python
client = anthropic.Anthropic()

targets = client.beta.organization.claude_tag.bundles.targets.list(
    "capp_011CZkZjLP1cWxj5EtMmdgbq"
)

for target in targets:
    print(f"{target.id}: {target.type}")
```

Targets show attachments to channels and workspaces and nothing more. An attachment to the organization's Slack defaults, or to a rule that covers many channels, doesn't appear in this list and has to be checked in claude.ai. The call belongs to the Claude Tag API, a beta limited to Claude Enterprise organizations.